Anyone who lets Claude work directly on the files on their computer may want to know what Claude intends to do before those files are altered. Claude Cowork, which accepts complete tasks handed off by a user, provides for this. After delegating a task, the person can review Claude's plan, and that review takes place ahead of the changes Claude makes on the machine.